**On-call card: match the complaint to the fix on Claude Fable 5.1**

Use this table when a report comes in about an agent running Claude Fable 5.1 through the Claude API.

| Complaint | Response |
|---|---|
| The loop makes one tool call per turn | Prompt it to batch independent tool calls |
| A small change rewrote the whole file | Prompt it to prefer targeted edits |
| It added unrequested fixes, extensions, or extra committed test files | Keep changes and tests to what the task asks for |
| The lead agent idles while subagents run | Let the lead agent keep working |
| The turn ended early, or it asked permission for work already requested | Prompt it to finish the whole task |
| Requests fail with `bound to a different conversation` | Keep the conversation history append-only |
| The harness edits earlier turns between requests | Keep the conversation history append-only |

Two complaints need more than a table row.

**"There is no text between tool calls."** By default, Claude Fable 5.1 writes fewer user-facing updates in long tool-calling turns than Claude Fable 5, more noticeably at higher effort and in longer tool chains. Users see minutes of quiet, or a last message limited to the final step. To surface the model's notes on what it found and what it's doing next, set `thinking.display` to `"updates"` (beta, with the `thinking-display-updates-2026-08-18` header) and show each non-empty `thinking` block as a status line.

**"It costs more or takes longer than the task warrants."** Look at effort, the primary control for trading off intelligence, latency, and cost. Start from the default, `high`, then run `low`, `medium`, `xhigh`, and `max` against your own evals.